**Q: How do I kill a background watch in Claude Code?**

Ask Claude to cancel it, or end the session. Either one stops a monitor, which is a background watch started with Claude Code's Monitor tool.

Monitors that a subagent started have one more off switch. A subagent is a helper that Claude spawns with its own context window, and when you stop it, for example from `/tasks`, the monitors it started stop with it. Keep that in mind if you still need one of those watches. Left alone, a watch that Claude started ends at its deadline, which is 5 minutes by default.